Application span, SDK span, Claude API span: those are the three levels, from outermost to innermost, that appear in OpenTelemetry when an Anthropic SDK call runs inside a span your application opened. A span is one traced unit of work. Your span contains the one the SDK produces, and the SDK's span in turn contains the one for the Claude API. In Python, a call placed within `with tracer.start_as_current_span("summarize_issues"):` makes `summarize_issues` the top level of that hierarchy.